The chat shows one headline line and a file path, and the developer of a bike shop's frame-sizing adviser is puzzled. She has just run an eval of her Claude-powered adviser, a graded pass over sample customer questions, and expected to scroll through every question and its score in the conversation.

In the `/claude-api build-eval` workflow of the claude-api skill, that detail lives in a `report.html` file. The individual cases, the prompts and the per-case scores are viewed there. Chat messages stay short and cover what was built, the number it produced, what needs her attention and the path to open.

One or two specific cases may still be called out in chat, but only when there is a reason to look at those first. To see how the adviser handled the question from a very tall rider, she opens `report.html`.